A company offering zero data retention (ZDR) to its end customers on Amazon Bedrock sets the account's retention mode to `none`, which makes Bedrock block any model that would store requests or responses. To avoid blocking a model in use, confirm first that each one permits that mode. When a model doesn't permit it, keep the current mode and ask your Anthropic account team; the same applies if the account or project serves Claude Fable. The answer is in the model's `allowed_modes`, returned by a `bedrock-mantle` request: ZDR works for the model when `none` appears there.